The `/tui` command in Claude Code controls which renderer draws the CLI, and it has three forms that you run inside a conversation:

```
/tui fullscreen
/tui default
/tui
```

`/tui fullscreen` saves the `tui` setting and relaunches Claude Code into fullscreen rendering, the flicker-free mode that is a research preview. `/tui default` switches back to the classic renderer. With no argument, `/tui` prints which renderer is active.